Everything looks healthy at a music-licensing startup: its rights-lookup agents still run after Google Kubernetes Engine (GKE) upgraded the cluster to a late 1.36 patch. The team plans to deal with the old sandbox API next quarter.

For self-hosted Claude Managed Agents, that plan is too slow if the cluster or any sandbox chart install still shows `v1alpha1`. From GKE 1.36.3-gke.1767000 up to, but not including, 1.37.2-gke.1325000, GKE serves both the `v1alpha1` and `v1beta1` APIs of the Agent Sandbox add-on. Sandboxes (the pods where agents run tools) that haven't moved can break on these versions.

Hold automatic upgrades and move to `v1beta1` immediately. The hold is a GKE maintenance exclusion: `no_minor_upgrades` for a 1.36 patch from 1.36.3-gke.1767000, or `no_upgrades` for 1.37, where GKE limits the exclusion's length. The move has to be finished before the exclusion ends.